**Our deploy pipeline runs on one engineer's credentials. Is there a better identity for it?**

*It calls the Claude API, and I'd prefer it not be tied to a particular employee.*

Use a service account. In a Claude Console organization, a service account is a non-human member meant for CI jobs and backend services. It holds an organization role and workspace roles the way a person does, and credentials issued to it don't depend on any employee's account. The Admin API creates one; in the Python SDK (`anthropic>=1.1.0`, beta):

```python
service_account = client.beta.organization.service_accounts.create(
    name="ci-research",
    description="Deploy pipeline for the research team",
)
```

This call needs the `org:admin` OAuth credential, because the service account endpoints reject Admin API keys. Afterward you can grant the account a role such as `workspace_developer` in the team's workspace.